An application that relies on the SDK, defines tools, uses message threads or submits work through the Message Batches API has extra rules to follow if it also resumes paused Claude turns. On the SDK side, for instance, the streaming helpers move an unfinished block out of `content` and into `incomplete_content`, a field that a raw stream does not fill. Each of these four combinations is covered in Anthropic's reference on using Resumable Messages with other features. Resumable Messages is in beta on the Claude Messages API, and its header is `resumption-2026-10-08`.